`RBACGroups.Set`, reached through `client.Beta.Organization.ClaudeCode.ManagedSettings` in the Anthropic Go SDK, sets the Claude Code managed settings of a single RBAC (role-based access control) group. This beta method takes a context, the group's ID as a string, and a params struct. It sends POST /v1/organizations/claude_code/managed_settings/rbac_groups/{rbac_group_id} and returns `*anthropic.BetaClaudeCodeRBACGroupManagedSettings` along with an error.

```go
client.Beta.Organization.ClaudeCode.ManagedSettings.RBACGroups.Set(
	ctx context.Context,
	rbacGroupID string,
	params anthropic.BetaOrganizationClaudeCodeManagedSettingRBACGroupSetParams,
) (*anthropic.BetaClaudeCodeRBACGroupManagedSettings, error)
```